`terraform apply` with the Anthropic Terraform provider can't, in one run, create a Claude API workspace and also manage Managed Agents resources inside it. The provider authenticates before it plans, and the credential determines the workspace. The working pattern uses two configurations. The first creates the workspace and a Workload Identity Federation rule for it. The second runs with a credential for the new workspace and manages the Managed Agents resources.